A device administrator at a university research lab pushed Claude Code deny rules to laptops through MDM, the lab's device management tool. After the lab moved sign-in to a central service, most of those rules seem to have no effect.

The service is the Claude apps gateway, and precedence explains the symptom. When a device also has an MDM-delivered policy or a local `managed-settings.json`, gateway-delivered settings rank first. While the gateway delivers settings, Claude Code by default ignores most keys in those local sources.

Some keys are exceptions. Claude Code reads them from every admin source, and examples are the sandbox lock keys, `forceRemoteSettingsRefresh` and `env`.

For the deny rules, hooks and other settings the lab still needs, the administrator copies them into a policy under `managed.policies` in `gateway.yaml` and restarts the gateway, which reads that file once, at startup.